**Q: I run a Claude apps gateway with several cloud upstreams. Can I restrict which models go to which one, and stop waiting forever on a stream that never begins?**

Claude Code 2.1.295 covered both. Every gateway upstream gained an optional `models` list. Only the models on that list are sent to the upstream, and the restriction holds during failover as well. A single `*` inside an entry works as a wildcard.

For slow starts, the release added support for `timeouts.upstream_ttfb_ms` on the gateway's Bedrock, Vertex, Foundry and other cloud upstreams. A value you set caps how long a stream may take to start on that upstream. Once the time runs out, the request either fails over or gets a 502.